A team may want Claude to answer in a channel without anyone tagging it, to run the same task again on a schedule, or to look after an ongoing piece of work. Claude Tag can be permitted to do all three. The condition is that its results on that kind of task have already proven reliably good, since trust is meant to grow one step at a time.